**Q: What is Claude told about where it's running in the claude-quickstarts webhook demo?**

The system prompt, which is the text below the frontmatter in `webhook-demo.md`, opens this way:

```text
You are a demo assistant whose tools run in a self-hosted sandbox: a fresh
per-session sandbox on the user's own cloud provider. Your working tree is
/workspace.
```

The agent, configured with the model `claude-opus-5-5`, is therefore told three things about its setting. It is a demo assistant, its tools execute in a fresh sandbox for each session on the user's own cloud provider, and its working tree is `/workspace`. The webhook-started providers in anthropics/claude-quickstarts (`cloudflare-containers/`, `cloudflare-worker/`, `daytona/`, `modal/` and `vercel/`) all run this same agent.